**Turning off only the built-in `/ship`**

To disable Claude Code's built-in `/ship` without also disabling `/steward`, you need Claude Code v2.1.333 or later and one entry in a settings file, followed by a restart. The entry belongs under `skillOverrides`, and its key isn't `ship`, because `"ship": "off"` would turn off your own command of that name. Settings know the built-in command as `ship-local`, so the entry is:

```json
{
  "skillOverrides": {
    "ship-local": "off"
  }
}
```